**I copied the EKS example values from the self-hosted Claude Managed Agents archive unchanged. Any behavior in there I should know about?**

One setting affects your data: the Amazon EKS example deletes a session's files after 7 idle days. That differs from the chart's own default, where `dispatcher.retentionDays` is `0` and age-based deletion of `/workspace` volumes is off. If your sessions can sit for more than a week between messages, review that before you rely on the file.

The example came from `kubernetes/chart/examples/` in the release archive. That folder holds a complete values file for each kind of Kubernetes cluster, so it's also the place to start when you set up another kind later.